**`plugin_<plugin>_<server>[not started: no mock]`**

`plugin_<plugin>_<server>[not started: no mock]` is an entry in a case's `mocked:` progress line during `claude plugin eval` in Claude Code v2.1.269 or later. It marks a substitute MCP server, one of the stand-ins Claude Code registers by default under the plugin's server names, that has no mock files. Because a tool without a mock file isn't available to Claude, none of that server's tools can be called.